`plugin_limit_exceeded` has two triggers that must occur together in the Claude Tag API (beta, Claude Enterprise organizations only): the request adds a plugin that the Bundle doesn't already hold, and it contains more than 200 distinct IDs. The status is `400`. Without an added plugin the error doesn't apply, so a list longer than 200 can go back exactly as it was read, or with entries removed.